MoSCoW, as described in the roadmap-update skill of Anthropic's Product Management plugin, sorts roadmap items into four categories. Must have items are non-negotiable commitments, and the roadmap is a failure without them. Should have items are important and expected, but delivery is viable without them. Could have items are desirable but clearly lower priority, included only if capacity allows. Won't have items are explicitly out of scope for the period and are important to list for clarity. The skill suggests MoSCoW for scoping a release or quarter, negotiating with stakeholders about what fits, and forcing prioritization conversations.